**Q: Is it safe to hard-code today's Claude API limits in our config as permanent constants?**

Treat them as values that can change. They come from your organization's usage tier, the level that sets your spend limit (maximum monthly cost) and your rate limits (requests per minute and tokens per minute), and that tier is not fixed. An organization can move to a higher tier over time. It can also ask for more by requesting higher limits, a topic covered in the Rate limits documentation at `https://platform.claude.com/docs/en/api/rate-limits`.

Keep the numbers in configuration that you can edit, and compare them with the Claude Console now and then: `https://platform.claude.com/spending/rate-limits` shows rate limits, and `https://platform.claude.com/spending/spend-limits` shows spend limits.